For a company that intends to serve customers with Enterprise Frontier Safeguards (EFS) on Claude Platform, the card under **Programs** in the Verification Portal should refer to those customers. Where it doesn't, a prompt has to be answered before the terms are accepted, and the admin can't reverse the answer without help. A missing prompt is a reason to stop and ask the account team. The option to pick is **Customer use**.